The head of operations at an asset manager, Deepak, has been asked which teams should try a new fund classification tool first. The European rules it covers are not final, and he is unsure whether anyone needs it yet.

The tool is the Clarity AI plugin for Claude, which simulates how investment funds may be classified under SFDR 2.0, the European Commission's proposed framework. Clarity AI's listing in the Claude marketplace names the intended users. It calls the plugin "Ideal for ESG analysts, portfolio managers, and compliance teams preparing for the regulatory transition before final rules are published."

That description answers both of Deepak's questions. The three groups to approach are his ESG analysts, his portfolio managers and his compliance team. On timing, Clarity AI positions the plugin for the period before final rules are published, when those teams are preparing for the transition.